# Stored and inherited settings in the Claude Tag API

The Claude Tag beta API keeps settings for Slack at several settings levels. A Slack channel can store its own value for a setting such as `enabled` or `model`, and so can a Slack workspace. A setting that a level does not store is inherited. The read endpoints can therefore answer two different questions: what a level stores, and what applies there.

```
GET /v1/organizations/claude_tag/slack_channels/{id}
GET /v1/organizations/claude_tag/slack_workspaces/{id}
```

By default, Get Slack Channel fills `settings` with what the channel itself stores. A null value means the channel has not set that setting and inherits it. Get Slack Workspace behaves the same way for a workspace.

Adding `include_inherited=true` switches to the resolved view. For a channel, `settings` then holds what applies once the settings levels above it are taken into account. For a workspace, it holds what applies once the organization's Slack defaults are taken into account. If one of the settings levels cannot be read, the request fails with 503 rather than resolve against that level.

In both views, the `sources` object names the settings level that each value comes from. A caller reading a channel should use the source to decide whether a value belongs to the channel or was inherited. Checking for null is not the test.

List Slack Channels and List Slack Workspaces accept the same parameter. With `include_inherited=true`, every listed channel or workspace carries the settings that apply in it, and an unreadable settings level again produces 503. Pagination adds one condition: a `page` cursor resumes only a request that uses the same `include_inherited` value, so the view cannot change midway through a listing.